**Can I look up concert or game tickets without leaving Claude? A friend said StubHub has something for it, but I don't know where to find it.**

StubHub has a listing on the Claude marketplace, at claude.com/marketplace/plugins/stubhub. The listing carries the tagline "Find tickets on the World's Largest Ticket Marketplace" and says that StubHub makes it easy to explore live events directly from Claude. To set it up, go to that page and use the "Add to Claude" button, which opens in a new tab.